The facilitator guide is one of the items in Claude Academy's AI Fluency for pK-12 Train the Trainer kit. It gives the educator leading the workshop talking points for each slide, together with timing. The guide is built into the kit's ready-to-run workshop deck, where it takes the form of speaker notes that the facilitator can toggle on.